The rollout plan for unified Claude, the merged chat and Cowork experience in Claude Enterprise, has four recommended stages: security review, check settings, pilot with a small test group during the review, and whole organization. The security review comes first because it takes the longest. In that stage admins share the admin setup guide and the security best practices with IT, security and procurement. A review of Cowork in the cloud that is already underway carries over.